**The `capabilities` array in `system/init`**

`capabilities` is an optional array of strings on Claude Code's `system/init` event, the session metadata event in the `stream-json` output of `claude -p`. Each string names a protocol behavior that the running Claude Code version implements; `interrupt_receipt_v1` and `interrupt_cancel_queued_v1` are two examples. Programs should use the array for feature detection in place of comparing version strings, and they should ignore any value that they don't recognize.